**Q: Anthropic paused key polling for our federation issuer after our JWKS endpoint went down. How do I get it going again?**

Fix the upstream JWKS (JSON Web Key Set) endpoint first. Once it works, send `jwks_polling_disabled: false` via the issuer update endpoint, which is a POST. That re-enables the polling whose pause is shown by `jwks_polling_disabled_at` in the Anthropic Terraform provider's `anthropic_federation_issuer` data source. The data source attribute itself is read-only.

One restriction depends on how you authenticate. An OAuth caller cannot send this update when the issuer backs a rule with any scope other than `workspace:developer` or `workspace:inference`. In that case, use a Console session instead.